**Exam question with model answer: content blocks in the Claude Java SDK**

**Question.** A gardening app built on the Claude API receives seed catalogues in three ways: as a base64-encoded PDF, as a link to a PDF, and as the ID of a document in the Files API. (a) Build a document block for each. (b) Send one together with a text prompt in a single user message. (c) State what changes when content blocks are added on the beta builder.

**Model answer**

(a) All three cases use `DocumentBlockParam` from `com.anthropic.models.messages`, and only the source differs.

```java
DocumentBlockParam embedded = DocumentBlockParam.builder()
    .source(Base64PdfSource.builder().data(base64String).build())
    .title("My Document")
    .build();

DocumentBlockParam linked = DocumentBlockParam.builder()
    .source(UrlPdfSource.builder().url("https://...").build())
    .build();

DocumentBlockParam stored = DocumentBlockParam.builder().fileSource(id).build();
```

The title is optional, so it may be omitted without loss of marks. The Files API case uses the `.fileSource(id)` shortcut.

(b) Wrap the document with `ofDocument` and the prompt with `ofText`, then pass both in one list.

```java
.addUserMessageOfContentBlockParams(List.of(
    ContentBlockParam.ofDocument(linked),
    ContentBlockParam.ofText(TextBlockParam.builder().text("Summarize this").build())))
```

(c) On the beta `MessageCreateParams` builder, used with `client.beta().messages()`, the item type becomes `BetaContentBlockParam`. An image, for instance, is made with `BetaContentBlockParam.ofImage(BetaImageBlockParam.builder()...build())`. The method name does not change: it remains `.addUserMessageOfContentBlockParams(...)`.

**Examiner's note.** Part (c) is a naming trap. An answer that gives `addUserMessageOfBetaContentBlockParams` has copied "Beta" from the item type into the method name and is wrong.